**Practice problems: matching models to platforms for programmatic tool calling**

In these exercises, every request uses the Messages API with the code execution tool at `code_execution_20260120` or later. Programmatic tool calling is the feature in which Claude's code calls your tools from within the code execution container.

**Problem 1.** A lab wants to benchmark the feature on as many models as possible from one platform. Which platform fits?

*Solution.* The Claude API. It supports 19 models, more than any other platform, and includes Claude Mythos 5.2, Mythos 5.1, Mythos 5 and Mythos Preview.

**Problem 2.** A developer on Claude Platform on AWS plans to compare Claude Fable 5.2 with Claude Mythos 5.2. Which half of the comparison can run there?

*Solution.* The Fable half. Claude Fable 5.2, like Fable 5.1 and Fable 5, is supported on all four platforms: the Claude API, Claude Platform on AWS, Claude Models on Google Cloud (Anthropic managed) and Microsoft Foundry (hosted on Anthropic). The AWS list, the shortest at 15 models, covers Fable, Opus, Sonnet and Haiku and has no Mythos model.

**Problem 3.** An application pinned to Claude Opus 4.5 wants to adopt the feature. Must it upgrade first?

*Solution.* No. Claude Opus 4.5 is the lowest Opus version listed. It is supported on all four platforms, as are Opus 4.6, 4.7, 4.8, 5, 5.5 and 5.6.

**Problem 4.** How many platforms can serve the feature with Claude Mythos Preview?

*Solution.* One. Only the Claude API lists Claude Mythos Preview for programmatic tool calling, through its Messages API.